`glib_timeout_callback` is the function that the Zoom plugin's Video SDK Linux session-join example (anthropics/knowledge-work-plugins) registers with GLib to decide when the bot should stop. It casts its data pointer to `BotDelegate`, the example's event handler class, and asks `isRunning()`. A stopped bot causes the main loop to quit and the timeout source to be removed; a running bot keeps the check going.

```cpp
static gboolean glib_timeout_callback(gpointer data) {
    BotDelegate* del = static_cast<BotDelegate*>(data);
    if (!del->isRunning()) {
        g_main_loop_quit(g_loop);
        return FALSE;  // Remove this timeout source
    }
    return TRUE;  // Keep checking
}
```